Suppose an agent on the hosted Claude Managed Agents service uses the `xlsx` skill and you want to recreate it on a self-hosted server. Naming that skill directly gets the agent refused, and the same goes for `docx`, `pdf`, and `pptx`, because self-hosted servers lack the prebuilt skills. Their source is at https://github.com/anthropics/skills, and the way to bring one to your server is a custom skill upload.